**Our self-hosted runner launches Claude Code through a wrapper script, and some sessions carry huge tool lists. Does the wrapper need anything special for those?**

Yes. Claude Code 2.1.341, released on December 9, 2026, changed how self-hosted runner sessions with very long tool lists start. Your wrapper script must pass on three things: the `--session-args-file` flag, the `--sdk-url` flag and the `CLAUDE_CONFIG_DIR` variable. It must also start Claude Code version 2.1.341 or newer. Check that the script doesn't drop either flag or the variable, and that it isn't pinned to an older build.